**I have image bytes in Python. What does the request to Claude look like?**

*First time using vision with the Messages API.*

Encode the bytes as a base64 string, then place an `image` block with a `base64` source beside a `text` block in the `user` message's `content` array. Here `image_bytes` holds a JPEG that you've already loaded:

```python
import anthropic
import base64

image_data = base64.standard_b64encode(image_bytes).decode("utf-8")

message = anthropic.Anthropic().messages.create(
    model="claude-opus-5-6",
    max_tokens=1024,
    messages=[
        {
            "role": "user",
            "content": [
                {
                    "type": "image",
                    "source": {
                        "type": "base64",
                        "media_type": "image/jpeg",
                        "data": image_data,
                    },
                },
                {"type": "text", "text": "What is in the above image?"},
            ],
        }
    ],
)
```

For other formats, set `media_type` to `image/png`, `image/gif`, or `image/webp`.